# Allowlist review: extending a CLI rollout to Claude Desktop

A team that already runs the standalone Claude Code CLI is rolling out the Claude Desktop app and browser access to claude.ai. An engineer proposes adding these hosts to the existing proxy allowlist:

```text
claudemcpcontent.com
cdnjs.cloudflare.com
unpkg.com
```

**Comment 1: the Anthropic CDN is missing.** The hosts approved for the CLI cover the CLI. Claude Desktop and claude.ai additionally download their application code and user content from Anthropic CDN hosts, so add `assets-proxy.anthropic.com` and `*.claudeusercontent.com`.

**Comment 2: the wildcard was dropped.** The interactive widgets that show some tool results, including MCP Apps from connectors, come from generated subdomains of `claudemcpcontent.com`. Write the entry as `*.claudemcpcontent.com`. Without access to those subdomains, the apps keep running but the widgets don't load.

**Comment 3: only two of six library hosts are listed.** Artifacts can pull in JavaScript libraries, React or a charting package for instance, from exactly six external hosts. Four are absent from the proposal: `cdn.jsdelivr.net`, `cdn.tailwindcss.com`, `code.jquery.com` and `cdn.plot.ly`. No other external host can supply a library to an artifact, so these six complete the library part of the list.

The revised additions:

```text
assets-proxy.anthropic.com
*.claudeusercontent.com
*.claudemcpcontent.com
cdnjs.cloudflare.com
cdn.jsdelivr.net
cdn.tailwindcss.com
code.jquery.com
unpkg.com
cdn.plot.ly
```

These lines supplement the CLI's hosts. The reviewer also asks the engineer to compare the result against the network access requirements published for Claude Desktop before merging.